Three is the maximum number of follow-up offers, and none that the owner has turned down during the session comes back. The candidates depend on what the snapshot showed: a red flag on cash or receivables points to `invoice-chase` ("who owes me money"), a focus on growth points to `growth-pulse` ("is my marketing working"), and a wish for a weekly repeat points to `/monday-brief` ("Monday brief"). They follow a one-line summary of coverage at the close of business-pulse, a skill in Anthropic's small-business plugin.